No edit to a custom tool's definition is needed before an application can answer that tool's calls early and send the outcome later on the Claude Messages API, and no dedicated beta header is involved either. The one required declaration sits next to the custom tools in `tools`. It gives Claude something to call when it has nothing else to do or say until a result arrives. That declaration is the wait tool of the async tools feature:

```json
{ "type": "wait_20261101", "name": "wait" }
```